The AskUserQuestion HTML previews demo for the Claude Agent SDK has a server and a client. `server.ts` is a Node.js HTTP server that uses the `ws` library for WebSocket communication and `tsx` for TypeScript execution. It calls the SDK's `query()` function and maps SDK stream events to status updates. The client is a React 18 app built with Vite, with DOMPurify sanitizing the preview HTML and react-markdown rendering Claude's text output.